The "no extra cost" limit in `/claude-api latency-optimize` is checked against a Claude application's total cost per task. Individual changes are not each held to it. A lever that costs money can be tried alongside savings, such as a smaller model or fewer output tokens. The pairing counts only when its measured total is at or below today's cost and quality holds. If it misses either condition, the lever is described with its price.